**Q: A colleague's edit to a Claude Tag setting vanished right after my script ran, with no error on either side. How?**

Your write probably landed after theirs. No request in the Claude Tag API (beta, Claude Enterprise only) takes a precondition, so a script can't say "apply this only if nothing changed since I read it." When two callers change the same setting, or the same Bundle's instructions, one after the other, the last write wins and replaces whatever was changed since that caller's read.

An error is possible only with tighter timing. If the other change arrives while your request is still running, your request can return a `409` conflict error instead. Your script has to allow for both outcomes.